**How can my app tell when file checkpoints have been saved to disk?**

*I'm iterating over messages from the TypeScript Agent SDK and want to log when checkpoints get written. Is there an event for that?*

Yes. The TypeScript Agent SDK type for this is `SDKFilesPersistedEvent`, which is emitted when file checkpoints are persisted to disk. Match on `type: "system"` together with `subtype: "files_persisted"`. The `files` array holds `{ filename, file_id }` entries, the `failed` array holds `{ filename, error }` entries, and `processed_at` is a string. The event also carries `uuid` and `session_id`.

```typescript
if (message.type === "system" && message.subtype === "files_persisted") {
  for (const f of message.files) console.log(f.filename, f.file_id);
  for (const f of message.failed) console.error(f.filename, f.error);
}
```